A Claude Code hook can print JSON that parses cleanly and still have its permission decision or added context ignored, with no error reported. This happens when `permissionDecision` or `additionalContext` appears as a top-level key of the output, where Claude Code disregards it. Field placement is the thing to correct: both fields take effect from one level down, nested inside `hookSpecificOutput`.